A financial planning analyst at a portfolio company must show the board, year by year, how earnings get from today's figure to the target. The value-creation-plan skill in the private-equity plugin of Anthropic's anthropics/financial-services repository gives Claude a template for this walk, called an EBITDA bridge (EBITDA is earnings before interest, taxes, depreciation and amortization). Its columns run from Year 1 to Year 5, and its rows come in this order:

- Base EBITDA
- Organic revenue growth
- Pricing
- Add-on M&A
- COGS savings
- OpEx optimization
- Technology investment
- Pro Forma EBITDA
- Margin

The bridge starts from base EBITDA, gives each of the six levers its own row, and ends in pro forma EBITDA and margin. The template's cells are blank, to be filled for the specific company. This is Step 3 of the skill's workflow, and the skill's output includes an Excel model backing the bridge.